# Troubleshooting: An Uploaded File Cannot Be Downloaded from the Claude Files API

**Symptom.** You uploaded a file with the Claude Files API and can reference it in Messages requests by its `file_id`, but you cannot download it back.

**Diagnosis.** Look at the file object that the upload returned. Its fields are `id`, `type` (the string `"file"`), `filename`, `mime_type`, `size_bytes`, `created_at`, `downloadable` and `expires_at`, the last of which can be `null`. The relevant one appears in this excerpt:

```json
{
  "id": "file_011CNha8iCJcU1wXNR6q4V8w",
  "filename": "document.pdf",
  "downloadable": false
}
```

**Cause.** This is expected behavior. Every file that a developer uploads has `downloadable` set to `false`. The only files available for download are those created by skills or by the code execution tool.

**What still works.** An uploaded file can be referenced by `file_id` in Messages requests, and it can be managed through the list, retrieve and delete operations. Download is the one operation reserved for generated files.

**Resolution.** Keep your own copy of any original that the application must read again. Plan downloads around generated outputs, which is the pattern that makes the Files API especially useful alongside the code execution tool:

| File | Origin | Role | Downloadable |
| --- | --- | --- | --- |
| Dataset | Uploaded by you | Input to the tool | No |
| Document | Uploaded by you | Input to the tool | No |
| Chart | Created by the code execution tool | Output | Yes |